**Removed a repo from write access, and it popped up under read-only. Bug?**

*This is a Claude Tag Bundle. I never put the repo in the read-only list myself.*

That's expected when someone granted the repository both write and read-only access in claude.ai. A read lists a repository with write access only under `repositories`, so the second grant stayed out of view. Once you dropped it from the write access list alone, the remaining grant surfaced in `read_only_repositories`.

To end both grants through the Claude Tag API (beta, Claude Enterprise organizations only), send both lists to Update Bundle Repositories with the repository absent from each. For a Bundle that should keep only `acme/web`:

```json
{"repositories": ["acme/web"], "read_only_repositories": []}
```